**Decision guide: `query()`, `ClaudeSDKClient` or the Cookbook's `send_query()`**

Python developers building a research agent on the Claude Agent SDK can start from three entry points. Two belong to the SDK, and the third comes from a module that the Claude Cookbook builds on top of it.

**Does a later question depend on an earlier answer?** If it does not, the SDK's `query()` function fits, since every call is a separate, stateless session. If it does, use the `async with ClaudeSDKClient(options=ClaudeAgentOptions(...)) as research_agent:` context manager. It holds the conversation state, and each `receive_response()` call builds on what came before.

**Does the research include images or documents as well as the web?** Set `allowed_tools=["WebSearch", "Read"]` in `ClaudeAgentOptions`. The Cookbook pairs this with `ClaudeSDKClient`: one query analyzes a PNG chart through the Read tool, and the next one searches the web to validate or contextualize what the chart showed.

**Should other scripts be able to reuse the agent?** The Cookbook packages its research agent as `research_agent/agent.py`, whose main entry point is `send_query()`. Any Python script can import it. The module takes care of showing activity during execution, resetting context for new conversations, and rendering the final response as styled HTML.

**Who consumes the result of `send_query()`?** The `display_result` parameter decides this.

| Consumer | Setting | Outcome |
|---|---|---|
| A person in a Jupyter notebook | `display_result=True` (default) | A styled HTML card is rendered |
| Other code | `display_result=False` | Only the text result is returned |

```python
from research_agent.agent import send_query

text = await send_query(
    "What is Anthropic? Only do one websearch and be concise",
    display_result=False,
)
```